Priya often has hours of uncommitted edits sitting in her working tree while Claude Code fixes a separate bug in the same repository. She's nervous that a cleanup step could wipe them, so she has been copying the folder before each session.

In auto mode, the Claude Code permission mode where a classifier model checks actions instead of prompting her, the commands she fears are blocked by default:

```bash
git reset --hard
git checkout -- .
git restore .
git clean -fd
git stash drop
git stash clear
```

The classifier presumes each of these six would discard uncommitted changes. Force pushes are blocked by default too. A normal push to a branch of the repository she's working in is allowed by default, unless it's a non-default branch whose name marks it as a deploy or publication target, such as `production` or `gh-pages`.